**Q: Is there anything in Anthropic's Small Business plugin that spells out what can go wrong with the review-reputation skill?**

Yes. The review-reputation skill ships with a reference file devoted to common mistakes. It lives in the GitHub repository anthropics/knowledge-work-plugins at `small-business/skills/review-reputation/reference/gotchas.md`. The entries follow one pattern: a "Why it matters" explanation of the harm, followed by a bad approach set against a good one. Topics include posting public review responses without approval, blending rating averages across platforms, treating a partial web scrape as complete, and offering a discount the owner never authorized.